**Q: Our Claude requests never set a response schema, we only mark tools as strict. So the schema caching that structured outputs do doesn't touch us, right?**

It does apply to you. Strict tool use, meaning `strict: true` on tools, runs through the same grammar pipeline as structured outputs, the feature that makes Claude's response follow a JSON schema. Both therefore share one set of Zero Data Retention (ZDR) terms, and the eligibility is qualified:

- Your prompts and Claude's outputs are not stored.
- The JSON schema alone is cached, for up to 24 hours since last use.
- Restrictions apply to Covered Models.

Using `strict: true` without any response schema leaves these terms unchanged, because they cover strict tool use directly.